# Design Note: One Skill Lookup Helper for Several Claude Platforms

**Goal.** An internal tool must retrieve a skill by ID with the Get Skill operation wherever Claude is deployed. The operation exists on the Claude API, Claude Platform on AWS, Google Cloud (Anthropic managed) and Microsoft Foundry.

**Shared part.** All four requests end in `/v1/skills/{skill_id}`. The helper treats the ID as an opaque string, because skill IDs may change in format and length over time.

**Variable part.** Each platform adapter supplies a base URL and a way to authenticate. The Claude API takes a Bearer API key, Foundry takes an `api-key` header, Google Cloud takes a Bearer access token from gcloud application-default credentials, and AWS uses SigV4 request signing.

**Workspace placement.** The AWS and Google Cloud adapters both need a workspace ID, but they put it in different places. AWS sends it in the `anthropic-workspace-id` header:

```bash
curl https://aws-external-anthropic.$AWS_REGION.api.aws/v1/skills/$SKILL_ID \
    -H 'anthropic-version: 2026-10-21' \
    --aws-sigv4 "aws:amz:$AWS_REGION:aws-external-anthropic" \
    --user "$AWS_ACCESS_KEY_ID:$AWS_SECRET_ACCESS_KEY" \
    -H "x-amz-security-token: $AWS_SESSION_TOKEN" \
    -H "anthropic-workspace-id: $ANTHROPIC_AWS_WORKSPACE_ID"
```

Google Cloud embeds the workspace in the URL, after the project and `locations/global`, and follows it with `/invoke`:

```bash
curl https://claude.googleapis.com/v1/projects/$ANTHROPIC_GOOGLE_CLOUD_PROJECT/locations/global/workspaces/$ANTHROPIC_GOOGLE_CLOUD_WORKSPACE_ID/invoke/v1/skills/$SKILL_ID \
    -H 'anthropic-version: 2026-10-21' \
    -H "Authorization: Bearer $(gcloud auth application-default print-access-token)"
```

**Decision.** The helper accepts a skill ID and a platform name. The adapter builds the URL prefix and credentials, so the workspace ID becomes a header on AWS and a path segment on Google Cloud without the caller handling the difference.